The litigation-legal plugin's `/cold-start-interview` skill includes a "Why this matters" explanation, offered if the user pushes back on the time that setup costs. It says that every matter intake, portfolio status and brief draft reads from the configuration the interview writes, so a generic configuration gives generic output: a default risk matrix, a default citation style, a generic privilege-log format. It calls two inputs especially load-bearing, the pivot fact (if the user is firm-side) and the seed documents, the exemplars a user uploads.